When a task involves complex images or video and the goal is the full benefit of Claude Fable 5.1's ability to analyze, crop, and visually check what it sees, three things need to be in place. The model runs as an agent. It can reach the raw image or video files. It has basic libraries for processing them, such as PIL and OpenCV. A container that holds the files and the libraries, made accessible to the agent, is the recommended setup.